**I edit by instinct and can't list my rules. How do I get Claude to figure them out for a skill?**

Show Claude a before and an after. Give it the original and your improved version together, then ask what rules connect them:

```
Here is a poorly written paragraph:
[original paragraph]

Here is my better rewrite of it:
[your rewrite]

Can you extrapolate the implicit rules I followed when rewriting this paragraph?
```

Read the rules Claude proposes and decide whether you agree with them. Tell Claude which ones to change, drop or add. After that, ask it to make the skill, a set of written instructions that Claude opens when a job matches it.